**What a "beta" label does and doesn't tell you**

The word "beta" next to a feature name doesn't settle whether the feature works on Claude Models on Google Cloud (Anthropic managed), the Claude API run by Anthropic and reached through a Google Cloud project. A beta feature can be in one of three situations.

*Supported, with conditions on the call.* The Usage and Cost Analytics API and the Safety Cases API are both beta and both available. Requests go to the base URL without the workspace, the same one that the Activity Feed and the workspace endpoints use. Among the three predefined IAM roles, only `roles/claude.admin` permits usage, cost, and Safety Cases API calls.

*Restricted to selected organizations.* Some beta features are open only to chosen organizations. Setup creates a new Anthropic organization for your Google Cloud project, separate from any your company already has, and that new organization needs access of its own before it can use such a feature.

*Unsupported.* Linked billing and workload authorization grants are beta features that aren't available on this offering. Signing in with Claude is also beta and unsupported, though it has a stated alternative: create the app in an organization on the first-party Claude API.

The absence of the label is no guarantee either. MCP tunnels are unavailable here. The legacy Usage and Cost API is only partly supported: its usage endpoint works, under the same base URL and role rules as the analytics API, and it is the only endpoint of that API on offer.